**Q: New here. Is Claude Mythos 5.2 a smarter tier above Claude Fable 5.2 that I can pay extra for?**

No. Claude Mythos 5.2 (`claude-mythos-5-2`) is the same model as Claude Fable 5.2. Capabilities, limits, per-token pricing and API behavior all match. That includes the history-editing check, the rule about editing earlier conversation turns, which is enforced for every account on both.

What differs is who may call it. Claude Mythos 5.2 is available only to organizations verified through Anthropic's verification programs, such as the Cyber Verification Program. Use it only when your organization has that access. Everyone else should put `claude-fable-5-2` in their Claude API requests, since Claude Fable 5.2 is open to all customers.